A crop-monitoring startup turns sensor readings into field reports with Claude, using pods on Amazon EKS. The team wants the shortest setup for letting those pods sign in to the Claude API, but it also plans to move the nightly report job to Lambda next quarter.

Workload Identity Federation (WIF), where a workload exchanges an identity token for Claude API access, gives EKS workloads two paths. The Kubernetes projected-token path takes fewer configuration steps, and its limit is that it works only inside a pod. The other path, which is the recommended one, calls the AWS STS `GetWebIdentityToken` API and works anywhere AWS credentials are present, including Lambda, EC2, ECS, and EKS.

Code that stays in pods can use projected tokens. The nightly job cannot carry that path to Lambda, so it needs the STS path once it moves.